**How to prepare for adding and listing a service account's workspaces in the Claude API**

The Claude API groups several operations under `/v1/organizations/`, and two of them deal with the workspaces attached to a service account: "Add Workspace To Service Account" and "List Workspaces For Service Account". Both use the same path and accept the same kind of credential, so a single preparation covers them.

*Step 1: obtain the right token.* These operations require an OAuth access token that carries the `org:admin` scope. One way to get such a token is to run this command:

```
ant auth login --scope org:admin
```

The other way is through a workload identity federation rule, where workload identity federation is abbreviated WIF. An Admin API key cannot stand in for the token, because these endpoints do not accept Admin API keys.

*Step 2: add the workspace.* The add operation is a POST, with the service account's identifier placed where `{service_account_id}` appears:

```
POST /v1/organizations/service_accounts/{service_account_id}/workspaces
```

*Step 3: list the workspaces.* The list operation keeps the path unchanged and switches the method to GET:

```
GET /v1/organizations/service_accounts/{service_account_id}/workspaces
```

Since the two paths are identical, the HTTP method alone determines whether a request adds a workspace or lists the workspaces for that service account. The same credential rule governs both steps: an `org:admin` OAuth access token is required, and an Admin API key is not accepted. Anthropic's reference entries for these endpoints point readers to the guide "Manage WIF with the Admin API".